# Three questions the Claude API asks about a replayed thinking block: Claude Haiku 5.5

When a Claude API client sends earlier `thinking` blocks back in `messages`, the reasoning they hold reaches the model only if each block passes the platform's checks. Claude Haiku 5.5 shows all three.

**Can this model read the block?** A block's `signature` records the model that produced it, and the *model check* runs first. Claude Haiku 5.5 reads thinking from Claude Sonnet 5, Claude Opus 4.8, Claude Haiku 4.5 and earlier models. It cannot read thinking from Claude Opus 5, Claude Opus 5.5, Claude Sonnet 5.5, or any Claude Fable or Claude Mythos model. A move onto it from an Opus 5-series model, Claude Sonnet 5.5, or a Fable or Mythos model is a downgrade, and so is a move from it to a model that cannot read its blocks. The blocks are dropped with reason `model_binding_mismatch`, and the request returns 200 in both `"error"` and `"drop_block"` modes.

**Is the conversation before the block unchanged?** This is the *prefix check*, governed by `prefix_mismatch_behavior`. On 2026-10-14, an edited history sent to Claude Haiku 5.5 produced a 400 in `"error"` mode, a `prefix_binding_mismatch` drop in `"drop_block"` mode, and a `thinking_mismatch_allowed` entry with the field unset. Claude Haiku 4.5 has no such check, so code that rewrote history without trouble there can fail on the newer model.

**Which account produced it?** Claude Haiku 5.5's blocks work only in the producing account or one linked to it. If another account sends one, the block is dropped and the request succeeds. With the beta header, the Claude API and Google Cloud Vertex AI report the drop as `organization_binding_mismatch`; without the header it is silent.